**Handoff note to the ingestion team: what Security posture detections need from storage**

Your team now owns the pipeline that brings Security posture activities into our security information and event management (SIEM) system. The detections downstream are adapted from Anthropic's sample rules, which alert on changes in an organization's Security posture using activities that the Compliance API Activity Feed records. They depend on the Compliance API being enabled and assume that the SIEM already holds the activities.

Please preserve three properties.

First, store unfamiliar values. The fields `control`, `action` and `status` can gain new values, and an activity must not be dropped because no rule lists what it carries. A new `action` value can record an acceptance of risk. If you tag automatic changes, derive the tag from `actor.type` and not from the value of `actor.service`.

Second, keep `id` intact, because activities are deduplicated by `id` before any rule counts them. The counting rule looks for one person making more attestation changes in a short time than is usual for us:

```
type == "org_security_control_attestation_updated"
AND actor.type == "user_actor"
| group by organization_uuid, actor.user_id over a sliding 1 hour of created_at
| where count(distinct id) >= 10
```

It also needs `organization_uuid`, `actor.user_id` and `created_at`. The 1-hour window and the threshold of 10 are Anthropic's examples, and we will replace both after looking at our own activity. The query is in no particular query language.

Third, tell us before any change of schema. Storing the activities as Open Cybersecurity Schema Framework (OCSF) events is an option, and Anthropic documents how the Security posture fields map to OCSF. The sample queries use Activity Feed field names, so we would consult that mapping when adjusting our rules.